Every lesson in a Spanish tutoring app starts from zero. A learner who struggled with the past tense on Monday has to explain it again on Thursday, and the developer has been pasting hand-written notes into each new prompt.

Claude Platform's memory tool persists state across conversations, and it belongs in any agent that needs to remember prior sessions. Similar cases are a support agent that recalls a customer's earlier issues and a project assistant that tracks decisions made last week. It is declared in the `tools` array of the Claude API request with the type `memory_20250818` and the name `memory`:

```json
{
  "tools": [{ "type": "memory_20250818", "name": "memory" }]
}
```

If the tutor uses other tools to do its work, their entries go alongside `memory` in that same array.